**Web search together with JSON outputs**

Web search can be used in a Claude API request that also sets `output_config.format`, the field for JSON outputs that makes Claude's response follow a schema. The request succeeds. The limitation is in the result: the JSON carries no citations. This differs from enabling the citations feature directly alongside `output_config.format`, which the API refuses with a 400 error.